**Q: Zoom Video SDK, Linux, C++. Where does the entry-point object come from?**

You get it by calling `CreateZoomVideoSDKObj()`, which returns an `IZoomVideoSDK*`. The Video SDK Linux guide in the Zoom plugin for Claude describes the SDK as a singleton hierarchy: one main SDK object sits at the top, and the feature-specific objects, called helpers, are retrieved from it.

```cpp
// Main SDK singleton
IZoomVideoSDK* video_sdk_obj = CreateZoomVideoSDKObj();

// Get helpers for specific features
IZoomVideoSDKAudioHelper* audio = video_sdk_obj->getAudioHelper();
```

Obtaining this object is the first step of the guide's three-step pattern, which continues with implementing a delegate to receive callbacks and then subscribing to data and using the feature.